Money and time both matter when explaining the bill for a Claude Managed Agents session, and token totals alone show neither. The money is reported as an amount with its currency, rounded to the nearest cent, in `list_cost`. The time that runtime pricing is based on is reported in `active_seconds`, where a stretch during which threads ran concurrently is counted a single time. Both fields ride on the `session.usage` event with the session's cumulative token totals.